# Troubleshooting: refused catalog writes and proxy routing in the MCP Inspector CLI

The entries below cover the MCP Inspector CLI (`mcp-inspector --cli`). The catalog is the Inspector's file of named servers, and the secret store is where it keeps `env` values and client secrets.

**A write with `--config` is refused.** The methods `servers/add`, `servers/edit` and `servers/remove` never modify a file passed with `--config`. Their only destination is the writable catalog: the file given to `--catalog`, the one named by `MCP_CATALOG_PATH`, or the default. Drop `--config` and run the write against one of those.

**A write that includes `-e` is refused.** Check whether the secret store is in memory. Such a store lasts only until the run exits, so the CLI declines to accept `-e` values that it would lose.

**A rename is refused although no `-e` was passed.** The in-memory rule also covers `--rename`. The syntax below is correct, but the command is rejected while the secret store is in memory:

```bash
mcp-inspector --cli --method servers/edit --server my-server --rename my-renamed-server
```

**A remote server is not reached through the expected proxy.** Look at the environment of the run. For remote HTTP/SSE servers, the CLI selects its proxy from `HTTPS_PROXY` or `HTTP_PROXY`, and it also reads the lowercase spellings `https_proxy` and `http_proxy`, so inspect both cases. A host listed in `NO_PROXY` is exempt from the proxy, which explains a connection that bypasses it.